**Briefing for workspace admins: claude-tag-oncall**

**Your role.** The claude-tag-oncall plugin, published in anthropics/claude-tag-plugins, gives @Claude oncall skills in Slack. It reaches tools through agent connectors, the connections that a workspace admin sets up for Claude under Claude's own identity.

**What to connect, and in what order.** The plugin's README ranks the tools roughly by priority. A code host comes first and metrics/monitoring second. Error tracking, paging/incidents, tickets, runbooks/docs and feature flags follow in that order, and a status page is last.

**The connector with the strongest warning.** The README describes a monitoring connector as "extremely important, not a nice-to-have". Leaving it out means no live metric access at all, so an investigation has only the alert's text to read instead of the signal. Onset, magnitude and scope then cannot be established.

**How much access is useful.** According to the README, agent connectors allow Claude to investigate and resolve issues on its own. Read-only access is already enough for the entire investigating side.

**How gaps are reported.** When an investigation had to depend on pastes and exports, the last line of its final report recommends an agent connector for the tools that were missing.

**Standing instructions.** One of the plugin's two customization routes belongs to the admin. Admin-controlled configuration can deliver the plugin together with its standing instructions. Because the instructions arrive with the plugin, they need no per-team setup.